Detailed Findings is the part of a brand-review output that reports each issue found in the content. The brand-review skill, from the marketing plugin in Anthropic's knowledge-work-plugins repository, tells Claude to use a table with four columns: Issue, Location, Severity and Suggestion. The skill shows the table header like this:

```
| Issue | Location | Severity | Suggestion |
|---|---|---|---|
```